Sometimes there is no time to build an eval before trying a speed change in a Claude API project, yet shipping blind is unappealing. A cheap middle course is to take a sample of real inputs, collect what the application produced before and after the change, and read the pairs together. Findings from this exercise are reported as directions, not wins, and keep the "quality not checked" marking. The method is comparing old and new outputs side by side.